**Zapier's Cowork-built influencer dashboard sounds like a prettier report of past results. Is that all it amounts to?**

Not according to Matt Brown, the Senior Manager of Influencer Marketing at Zapier who built it with Claude Cowork. He told Anthropic, "What started as a reporting gap is now the system guiding our investment decisions across the entire influencer program." In his description, the dashboard moves the team from retrospective reporting to forward-looking guidance. It informs three kinds of decisions: which channels to double down on, which content performs best, and where budget should be reallocated.